**Q: Am I right that a Claude for Legal dashboard doesn't always need an Excel version?**

Correct. The dashboard template in Anthropic's claude-for-legal repository marks Excel as "optional, where it fits." It names `tabular-review`, `renewal-tracker` and `entity-compliance` as good fits, along with anything the user will take into a meeting or share with a non-technical stakeholder. Two conditions apply when an Excel version is produced. It must use the existing Excel output spec, and it must apply the formula-injection defense, which guards against attacker-controlled cell content executing as a spreadsheet formula.